**Four mistaken beliefs about Claude's cache diagnostics, corrected**

Cache diagnostics explains prompt cache misses by comparing consecutive requests. A request opts in with a `diagnostics` object whose `previous_message_id` holds the prior response's `id`, or `null` when there is no prior response.

*"Zero cache reads on turn one means caching is broken."* The first turn fills the cache and does not read from it, so `usage.cache_read_input_tokens` is normally zero. Because that turn sends `previous_message_id: null`, its `diagnostics` field is always `null` as well. Neither value calls for investigation.

*"If the requests match, the cache must hit."* Matching requests are not enough, because an entry has to exist. When a turn with a real `previous_message_id` shows `diagnostics: null` and low or zero cache reads, check two things: whether the entry had already expired, and whether the prompt is shorter than the minimum cacheable length.

*"Adding `diagnostics` gives my request a new way to fail."* The feature works on a best-effort basis and never blocks a request or causes it to fail. When diagnostic information is missing, the response still arrives. It carries either the type `unavailable` or `cache_miss_reason: null`, and the second form means the comparison was still running.

*"It works wherever I run Claude, including Managed Agents."* Cache diagnostics is not available in Managed Agents. The `diagnostics` object belongs to the Messages API, so a developer who wants this explanation of a cache miss needs requests that go to `/v1/messages`.